An infrastructure lead doubts that code ported by an AI tool ever leaves the demo stage, let alone runs faster than what it replaced. She asks for a case that reached real customers. According to Anthropic's Wiz customer story, the cloud security platform's new Go PDF library, built with Claude Code, was deployed to production within days. It fully replaced the earlier arrangement, in which Wiz ran the Python library pypdf inside a resource-intensive sandbox, essentially a mini virtual machine that hurt performance and couldn't run everywhere. The story reports that the Go library processes PDFs at least 2x faster than the original Python implementation, while eliminating the sandboxing that had constrained the team. The 2x figure is a lower bound for Wiz's production PDF processing as reported in that story.